**Expiring signed URLs in conversation history**

*The images and PDFs in our chats live behind signed links that expire, so we regenerate the links before each Claude API call. The URL in an old message is therefore different every turn. Does that wreck the thinking blocks we send back?*

It doesn't, provided the new URL serves the same bytes. Preserved thinking uses a prefix check to confirm that the conversation before a replayed `thinking` block hasn't changed, and a rotated or re-signed URL for an image or document passes when the content behind it is identical. Keep refreshing your links as they expire. The thing to guarantee is that the file returned by the new link is byte-identical to what the earlier link served.